**Checks that always pass, always fail or can't be checked**

A check that passes whatever the quality of the skill is too easy. One that fails even on good output is too hard, and one that the output alone cannot confirm is unverifiable. Notice these cases while grading an Agent Skill eval, and fix them for the next iteration, which is the next pass through the eval loop. The principle behind this is to review the assertions themselves as well as their PASS and FAIL results.